`gcloud auth print-access-token` supplies a token for cURL requests to Claude Models on Google Cloud (Google managed), the Claude offering that Google operates in Agent Platform. The command depends on the gcloud CLI's own login, so `gcloud auth login` or `gcloud init` has to run beforehand.

```bash
gcloud auth login
gcloud auth print-access-token
```